# Memo to a new teammate: what Claude produced in a chat

You asked whether the Compliance API's Delete chat call also clears out the things Claude made during the conversation. For Claude Enterprise chats the answer depends on what was made.

Start with files that Claude gave the user. In the unified Claude experience, almost all of them are deleted along with the chat. There are two exceptions to remember. A file stays if another chat or project in the organization uses it. A file that Claude gave before October 8, 2026, can remain whichever way the chat is deleted.

Finding those leftovers is a matter of timing. While the chat exists, Get chat messages shows their `claude_file_` IDs in two fields: `generated_files`, and `files` on assistant messages. Save them. When the chat is gone, that endpoint no longer returns the IDs, and no other endpoint lists remaining files by chat. Even a list saved in time might not include every file that remains.

Using the saved IDs is less strict. You can pass each one to Delete file ahead of the chat delete or after it. A 404 is what you get for a file that is already deleted. Be careful with shared files, because Delete file removes a file even when another chat or project uses it, and every successful delete is permanent.

Code artifacts follow a separate rule. Deleting the chat leaves the ones Claude created in it, and also any that a user created by sharing content from it. Delete code artifact removes them.

You will meet a similar gap with classic projects, the kind that bundle chats. Delete project leaves their Cowork scheduled tasks, and no Compliance API endpoint deletes those. The user who owns a task can delete it in claude.ai.